Reading a Zoom Docs file as Markdown with the `get_file_content` tool calls for the scope `docs:read:export`; creating a new file with `create_file_with_content` calls for `docs:write:import`. Add whichever you want, then export the token you receive as the environment variable `ZOOM_DOCS_MCP_ACCESS_TOKEN`. That is how the Zoom plugin's OAuth guide sets up the dedicated Zoom Docs MCP connector. Scopes for Whiteboard MCP form a different set and are found in the Zoom plugin's whiteboard skill.